An independent developer, Aaliyah, wrote a server that lets Claude work with project files on a user's own disk. It has to run locally, since direct filesystem access is the whole point. She wants strangers to discover it through the Claude directory, and emailing a file around will not achieve that.

Packing it as an MCP Bundle (`.mcpb`), the single-click install format for Claude Desktop, does not get her listed. The directory no longer accepts MCPB submissions, and desktop extension listings there are deprecated. To distribute a local MCP server through the directory, a developer includes it in a plugin and submits that plugin. Aaliyah puts her server in a plugin and submits the plugin for listing. A remote MCP server is the other way to get a directory listing, but her tool depends on local files.